The ARN of the IAM role serving as execution principal for a Claude Managed Agents agent is available in Terraform as a String named `role_arn`. It sits inside `aws_role`, one of two nested attributes; the other is `service_account`, which is empty of fields. Both belong to `execution_identity` on the `anthropic_beta_agent` data source of the Anthropic provider.

```hcl
output "aws_role" {
  value = data.anthropic_beta_agent.lookup.execution_identity.aws_role
}
```